Transcripts from a Claude Managed Agents session remain stored until the developer deletes them, because sessions are stateful resources. This holds for sessions that use multiagent orchestration, the beta feature in which one agent coordinates with others. In data retention terms, multiagent orchestration is not eligible for Zero Data Retention, abbreviated ZDR. The only case outside that rule is self-hosted Managed Agents operating under Legacy ZDR.